Shareable prompts were added to the Anthropic Console to address a collaboration problem that Anthropic described. Developers, domain experts, product managers, and QA specialists often need to work on prompts together to get optimal results. Before the feature existed, according to Anthropic, teams copied and pasted prompts between documents or chat applications, which led to version control issues and knowledge silos.